**Q: What does `ANTHROPIC_PROFILE` actually do? My container sets it and also sets a federation rule ID and identity token.**

It names a configuration profile for the Anthropic SDK to load, from `<config_dir>/configs/<name>.json`. With this setting:

```bash
export ANTHROPIC_PROFILE=staging-profile
```

the SDK reads `<config_dir>/configs/staging-profile.json`.

In your container the profile wins, because `ANTHROPIC_PROFILE` ranks above the environment variables for Claude Platform's Workload Identity Federation (WIF). Constructor arguments, `ANTHROPIC_API_KEY` and `ANTHROPIC_AUTH_TOKEN` still rank higher than the profile.

Make sure the file exists in the image. When the named profile can't be found, the SDK reports an error and does not move on to the next credential source, so your federation variables won't rescue a missing file.